**My worker box sits behind NAT with no public address. Can it still execute tools for Claude Managed Agents, or does Anthropic need to call a webhook on it?**

It needs no inbound reachability. A `self_hosted` environment uses outbound-only connectivity: your worker, the process that executes tool calls, long-polls Anthropic's work queue and picks up work from there. Anthropic never dials into your network, so there is no endpoint to expose.

The requirement is the reverse direction, meaning the worker must be able to make outbound connections to Anthropic. Both ready-made workers do the polling for you: `EnvironmentWorker.run()` in the SDK and `ant beta:worker poll` on the command line.